`Branch <name> is not on GitHub` begins a line that `claude --cloud` can print when starting a Claude Code cloud session from the terminal. The session still starts, but not from your branch. The line names the actual starting point, which is either a pushed commit from your branch's history or the repository's default branch. Commits that exist only on your machine are absent from the session, and so are uncommitted changes.